**We're cutting over to a cheaper Claude API request design next sprint. What should be in place so we can prove the savings afterwards?**

Make sure the project's traffic can be read by itself. Confirming a saving after cutover means reading that one project's numbers from the Usage and Cost Analytics API, whose reports cover the entire organization. If the project's API key also serves other projects, their traffic blends with yours, and a change in spend can't be attributed to your work. Move the project onto a dedicated key or workspace first, then narrow both the `/usage` and `/cost` reads with `api_key_ids[]` or `workspace_ids[]`. A Claude Enterprise organization has no split by key or workspace, so those per-key and per-workspace reads don't apply there.